**Five assumptions that mislead latency tuning on Claude**

**"We never set effort, so every model runs at the same level."** Effort, the Claude API setting for how many tokens a model spends, has defaults that differ between models. Code that omits it can change level without notice when the model changes. Set it explicitly, and choose among the levels that the model accepts with the `thinking` setting in the request.

**"Tuning for speed means turning effort down."** Levels above the default belong in the test along with those below it, and the eval decides. A higher level is a paid lever, so the extra cost per task counts against the cost limit.

**"The smallest model finishes first."** Smaller Claude models usually deliver the first token sooner and write faster. The advantage can vanish when such a model produces several times as many tokens or needs more calls.

**"A larger model can only be slower."** Greater capability sometimes means fewer turns to the answer, which is why candidates come from both directions in the current lineup. The larger model's added cost per task is charged against the cost limit, just as higher effort is.

**"Swapping models for one hard turn is free."** A switch inside a conversation restarts the prompt cache, which holds the already processed prefix. For many pairs of models it also discards the thinking that the earlier model produced. Within one conversation, adjust effort and leave the model alone.